**Q: I looked inside an access token and `aud` holds my provider's own application identifier, not my MCP server's URL. Which setting do I change?**

Change the expected audience. The audience is the `aud` claim in a JWT, and it says who the token was issued for. The Model Context Protocol (MCP) authorization example servers (protocol version 2026-07-28) expect it to be the server's URL, `http://localhost:3000/mcp`. If your authorization server writes its own identifier into `aud`, the expected value has to become that identifier.

The setting is the `audience` option in the TypeScript and Python examples, and `ValidAudience` in C#. The identifier must belong to this MCP server only, so don't share one application registration between servers. Keep the server's URL as the `resource` in its Protected Resource Metadata.